**`suppressAlwaysAllowRule` in the Claude Agent SDK**

`suppressAlwaysAllowRule: true` is a hint that can appear in `options`, the third argument of the TypeScript `canUseTool` callback that answers Claude's tool approval requests. It marks a request for which the application should skip its always-allow choice, meaning the option that echoes a suggested permission rule back so matching calls avoid the prompt. The hint requires Agent SDK v0.3.268 or later. Python's equivalent third argument, `context`, doesn't carry it.